**The Desktop app OAuth client for in-app Google sign-in**

The OAuth client for Claude Desktop's in-app Google sign-in (19.28495.1 or later) to Claude Models on Google Cloud (Anthropic managed) is created in the Google Cloud console. Go to **APIs & Services > Credentials**, click **Create credentials > OAuth client ID**, and select **Desktop app** as the application type. Copy the client ID and client secret, since both are entered when configuring the app. Create a new client even if one exists for Google Cloud's Agent Platform, so that Claude Desktop doesn't reuse an earlier sign-in that has broader access.